**Q: Before I recommend it to our instructional coaches, what will someone be able to do after finishing AI Fluency for pK-12 Train the Trainer?**

This Claude Academy course sets three learning goals. First, learners see how the Train the Trainer workshop kit connects to the course AI Fluency for pK-12 Educators. Second, they understand why educator voice belongs at the center of AI decisions. Third, they know what the kit contains and how to use it to run a session of their own. Coaches who expect to lead AI fluency training for colleagues will find the third goal the closest match to that job.